**Worked example: listing what a coordinator agent depends on**

An engineer wants to see which agents a coordinator on Amazon Bedrock may start and where its skill folders come from. The `anthropic_beta_bedrock_agent` data source of the Anthropic Terraform provider (public beta) reads a Managed Agents agent and returns both.

```hcl
variable "agent_id" {
  type = string
}

data "anthropic_beta_bedrock_agent" "coordinator" {
  agent_id = var.agent_id
}

output "multiagent" {
  value = data.anthropic_beta_bedrock_agent.coordinator.multiagent
}

output "skills" {
  value = data.anthropic_beta_bedrock_agent.coordinator.skills
}
```

Because `version` is omitted, the data source returns the agent's most recent version.

The first output is null for a single-threaded agent. Otherwise the engineer follows `coordinator`, the only attribute nested in `multiagent`, to its `agents` list. The list names the agents that the coordinator may spawn as session threads. Each is resolved to a specific version, and the engineer reads it from the entry's `agent` object, where the String `id` sits beside the Number `version`.

The second output lists skill folders. For a folder described by `s3_mount`, three strings are available. The engineer takes the S3 folder from `s3_uri`, the bucket's AWS Region from `region`, and the mount location in the sandbox from `mount_path`.

When checking `s3_uri` against an expected value, the engineer allows for its format. The URI has exactly one `/` at the end, and any `{session_id}` within it comes back as written.